**Thinking is opt-in, right? My Claude API requests leave out the `thinking` field, so Claude Sonnet 5 shouldn't be doing any.**

**Answer:** That held for Claude Sonnet 4.6, where a request with no `thinking` field ran without thinking. Claude Sonnet 5 reverses the default: adaptive thinking is on, so the same request now runs with it and the model can emit thinking blocks. Omitting the field no longer switches anything off. To disable thinking entirely on Claude Sonnet 5, say so in the request:

```text
thinking: {type: "disabled"}
```

If you leave thinking on, remember that thinking tokens count toward `max_tokens`, the hard limit on total output.